BigCartel Sales & CRO Skills - Automations.app, a plugin in the Claude marketplace, covers eight areas of a Big Cartel shop according to its listing: product pages, mobile navigation, shipping clarity, checkout, limited drops, discounts, launch pages and opt-in signup flows. The listing says the plugin helps improve each of these and measures orders and profit with scorecards it describes as "small-shop-friendly."